**Exact-name `allow` for irreversible GitHub tools**

An exact-name `allow` in the local GitHub connector's `toolPolicy` takes effect for the seven irreversible tools in Claude Desktop 19.28495.1 or later on third-party inference. Those tools are `merge_pull_request`, `push_files`, `create_or_update_file`, `delete_file`, `actions_run_trigger`, `pull_request_review_write`, and `delete_repository`. The rules are the same as for the Microsoft 365 send tools. Such an `allow` set earlier takes effect when a device updates, so an admin who wants Claude to ask before every call sets the tool to `ask` before devices update.